A platform engineer named Tobias has been told to make Claude Code reprocess each request from scratch across his company while the team investigates odd caching results with one provider. His draft configuration puts the variable at the top level of the JSON, with a bare number as its value, and he wants to know the correct shape before rolling it out.

The feature being turned off is prompt caching, which lets the API reuse the start of a request that it recently processed. The organization-wide switch belongs in Claude Code's managed settings, in `managed-settings.json`:

```json
{
  "env": {
    "DISABLE_PROMPT_CACHING": "1"
  }
}
```

Tobias needs two corrections. `DISABLE_PROMPT_CACHING` sits inside the `env` block, and its value is the quoted string `"1"`. Set this way, it disables prompt caching for all models, so the organization gives up the speed and cost savings that caching provides.